**"Cache the results": in memory or on disk?**

A task that says only "cache the results" could mean either, and an agent might be tempted to support both behind a switch. A developer who wants a single implementation can give Claude Fable 5.1 Anthropic's scope prompt. If neighboring modules already cache in memory, that is the reading the surrounding code most directly supports, so the model is directed to build it, mention the assumption in its summary and write nothing for the disk variant.